A Lisp programmer does nearly everything inside Emacs, including running Claude Code in the `eat` terminal. He has read that Claude Code detects which terminals can use synchronized output, and he suspects that his is being overlooked.

His suspicion is sound: auto-detection misses some terminals, and Emacs `eat` is the example Claude Code's changelog gives. Claude Code 2.1.129 added an environment variable that force-enables synchronized output on such terminals:

```bash
CLAUDE_CODE_FORCE_SYNC_OUTPUT=1 claude
```

Setting the variable to `1` turns the feature on where detection would not have. It isn't specific to Emacs, so a user of another terminal that auto-detection misses can set the same variable. He checks that his installation is 2.1.129 or later and starts his next session with it set.